**Seeing which round of an agent's work used the tokens**

Priya maintains a TypeScript agent that triages bug reports. She sees one total when a run ends but wants token counts for each round of back-and-forth.

The Claude Agent SDK reports this per step, meaning one request/response cycle inside a `query()` call. In TypeScript, every assistant message wraps a nested `BetaMessage`, reached through `message.message`, that holds an `id` and a `usage` object of token counts:

```typescript
import { query } from "@anthropic-ai/claude-agent-sdk";

for await (const message of query({ prompt: "Summarize this project" })) {
  if (message.type === "assistant") {
    console.log(message.message.id, message.message.usage.input_tokens);
  }
}
```

Her teammate working in Python would read `AssistantMessage.message_id` and `AssistantMessage.usage`, with no extra nesting. In both languages, parallel tool use yields several messages with the same ID and identical usage, so each ID should be counted once. The per-step `output_tokens` value is a placeholder, and the real output count comes from the result message.